Filtering before reading is the goal when a tool returns far more records than the answer requires. On the Claude API, a script written by Claude can receive those records directly, drop or summarize them, and pass along just its final output, while the raw intermediate results never enter the context window. Programmatic tool calling, which needs code execution tool version `code_execution_20260120` or later, provides this behavior.